A startup sells a terminal coding agent built on Claude Opus 4.8. The agent pauses to ask the user for a go-ahead at nearly every step, and the founders want strong results without wasted tokens. Three changes serve both aims in coding products on this model.

First, set the effort parameter, which trades capability against speed and token spend, to `xhigh` or `high`. Second, build autonomous features into the product, an auto mode being one example. Third, cut down how many times the user has to step in.

The last two changes matter because Claude Opus 4.8 tends to reason more after user turns, so sessions with frequent back-and-forth generally consume more tokens than a run driven by one request.